The Rust SDK for the Claude API is not limited to the Claude API itself. According to Anthropic's public beta announcement of December 16, 2026, this software development kit works with the Claude API, Amazon Bedrock, Claude Platform on AWS, Claude Models on Google Cloud, and Microsoft Foundry. For Claude Models on Google Cloud, it covers both the Anthropic managed and the Google managed options.